Kai, a cybersecurity company that builds for Fortune 500 and Global 2000 enterprises, chose Amazon Bedrock as its access path to Claude. The vulnerability data, asset metadata, and environment context its customers put into the platform come with hard requirements about where it goes and who can access it. CTO Damiano Bolzoni said that for a security platform handling sensitive data at Kai's scale, the access path to the model is not an implementation detail but "a security decision in its own right."